**When an edit costs more than a cache miss**

Developers often assume the worst result of tweaking a tool description mid-conversation is paying to rebuild the prompt cache. On some Claude models the request itself can fail. If the tools, the system prompt or a previous message were altered, and the request also returns thinking blocks from earlier turns, the Claude API can answer with status 400. The models affected are those with preserved thinking. Appending a mid-conversation system message, where the model supports one, changes instructions without touching what was already sent.